**Q: Which Anthropic SDK releases default to API version 2026-10-21?**

Eight releases do: seven client SDKs and the ant CLI, Anthropic's command-line tool. Each is a new major version, and Anthropic's changelog lists them as follows:

- Python SDK 2.0.0
- TypeScript SDK 1.0.0
- C# SDK 13.0.0
- Go SDK 2.0.0
- Java SDK 3.0.0
- PHP SDK 1.0.0
- Ruby SDK 2.0.0
- ant CLI 2.0.0

The numbers differ by language. Python, Go, Ruby and the ant CLI are at 2.0.0, TypeScript and PHP are at 1.0.0, Java is at 3.0.0 and C# is at 13.0.0. All eight send API version 2026-10-21 by default.